Two kinds of Slack channel can't be removed through the beta Claude Tag API by any Claude Enterprise organization, and turning Claude off doesn't help. Group direct messages are one kind, and a cleanup job should pass over them. The other kind carries certain owner-managed settings from claude.ai, a restricted runner pool for example, and removing it is a job for an organization owner working in claude.ai. Either way the channel stays, and the response is `400` without an `error_code`.